Maximum request size, the cap on how large a single request can be, went up for two Claude APIs on October 28, 2026. Anthropic raised it from 32 MB to 128 MB for the Messages API and for the Token Counting API. The announcement covered the first-party Claude API, so the 128 MB figure was stated for that platform only.